**Who can claim Claude subscription API credits, and from which page**

Claiming the monthly Claude API credits in a Max, Ultra, or Team plan means linking the plan to a Claude Console organization. One person performs the link, and that person needs a qualifying role on both sides.

| | Max or Ultra | Team |
| --- | --- | --- |
| Role on the Claude plan | The subscriber | Primary Owner or Owner |
| Role in the Console organization | Admin or Billing | Admin or Billing |
| Page on claude.ai | **Settings > Billing** | **Organization settings > Billing** |

From that page the procedure is identical for all three plans. In the **API credits** section, select the Console organization that should receive the credits. The act of linking accepts the program terms.

Roles aren't the only condition. The plan has to be active and in good standing, and a new subscriber must have been on an eligible plan for 7 days before claiming. Buying the plan through Claude for iOS or Claude for Android doesn't disqualify it, but the claim is made on claude.ai in a web browser.

Two places show you where things stand. Before the claim, look at the claude.ai settings page: ineligible subscribers see no API credits there, and anyone who thinks that is a mistake should contact support. After the claim, look at the Console Billing page, `platform.claude.com/spending/billing`, where the **Promotional credits** section gives the amount and the expiry date.